**App settings changed, and refreshes started failing**

Someone clears the default workspace or removes `offline_access` from a Claude Platform OAuth (beta) app, and customers' Linked billing token refreshes begin to be rejected. The error is `unauthorized_client`, and its `error_description` field normally says what is wrong. Restore the setting and the refresh can be sent again. Swapping or archiving the operator service account produces the same error code for every working refresh token, with an important difference: in that situation repeating the request can't help.